**How fast do requests start failing after a customer unlinks, and what error should my code catch?**

Typically within about 10 seconds. This applies to Linked billing, the Claude API beta for billing your app's requests to a customer's Claude organization, when a connection has ended, your app still exists, and no new connection has replaced the old one. Requests billed to that customer are then refused with `user_profile_billing_not_authorized`.

Handle a second error too. A request that carries the ended connection's access token can get a `401 authentication_error` instead, so code that watches only for the first error can miss an ended connection. The timing is typical, not fixed, so refusals may not begin at the exact moment of the unlink.